An exam-practice site has Claude answer multiple-choice questions and also write study explanations. To stop long replies, the developer lowered the length cap on every Claude API request. The letter answers still work, but explanations now end halfway through a word.

That cap is the `max_tokens` parameter, a hard limit on the length of the generated response. When the response reaches `max_tokens` tokens, the API cuts it off, perhaps mid-sentence or mid-word, and the result might require post-processing.

As a way to reduce latency it is a blunt technique. It is usually most appropriate for multiple-choice or short-answer responses where the answer comes right at the beginning. The site's letter answers match that description. The explanations don't, so for those the developer can raise `max_tokens` and ask Claude in the prompt to be concise, with a sentence or paragraph limit.